**Q: I'm new to this and keep seeing "Agent Skills" mentioned alongside Claude. What are they supposed to change about how Claude works for me?**

In Anthropic's on-demand webinar "Agent Skills: Transform Claude from Assistant to Specialized Agent," the answer is a change of role. The webinar says Agent Skills take Claude from a conversational assistant to a specialized agent, one that carries out complex, repeatable workflows fitted to your particular needs. It calls this the Skills mental model and also puts it another way: Claude goes from being a generalist to being a specialist in your specific workflows. According to the webinar, that specialist has access to your tools and your processes.